**What `unauthorized_client` leaves intact**

`unauthorized_client` is how Claude Platform OAuth (beta) says that your app lacks the setup for the request it made. When the pushed authorization request (PAR) endpoint or the token endpoint returns it, no authorization code is used up and no refresh token is revoked. When it comes from the revocation endpoint, `https://auth.claude.com/v1/oauth/revoke`, contact Anthropic support, or your Anthropic account team if you have one.